**How can my code tell whether a compliance review notice is a warning, a question or something else?**

Read `kind.type`. In the Claude API's beta Compliance API, each notice from `GET /v1/compliance/review/notices` has a `kind` field, which is an object and not a plain string:

```json
"kind": {
  "type": "response_requested"
}
```

Its `type` is one of four values:

- `response_requested`: Anthropic asks you to respond to the cases in the notice's `case_ids`.
- `warning`: Anthropic warns the organization.
- `question`: Anthropic asks the organization a question.
- `action_taken`: Anthropic took an action, such as a suspension.

A notice of kind `action_taken` also has an `action` object inside `kind` that identifies the action.